**Q: Is the rate limit on the Claude API the same for everybody? A friend at another company seems to get a lot further than we do.**

No, it isn't one fixed allowance for all customers. On the Claude API, your organization's rate limit depends on its usage tier, a level assigned to the organization that runs from Tier 1 to Tier 4. Your organization's rate limit is the one attached to whichever tier it currently holds, so your friend's company may simply be in a different tier from yours. To compare, open Settings > Limits, where your organization's tier is shown. The Rate limits page in the Claude docs has more information on the subject.